A consultant joins a client whose Microsoft cloud setup is a mix of template files and resources that are already running. The client wants everything managed with Pulumi, including the resources that exist today.

For this, the Pulumi plugin for Claude has the `pulumi-arm-to-pulumi` skill. ARM stands for Azure Resource Manager. The plugin's listing says the skill converts or migrates Azure ARM templates, Bicep templates or code to Pulumi, and that this includes importing existing Azure resources. That description reaches both parts of the consultant's problem: ARM and Bicep templates can be converted, and the resources already in Azure can be imported. After adding the plugin to Claude, she can ask for a migration of the client's ARM or Bicep templates and for an import of the existing Azure resources.